`output-300k-2026-03-24` is a beta header for the Message Batches API that allows up to 300k output tokens. Claude Opus 5.5 supports it, raising its ceiling above the 128K max output of the synchronous Messages API. The header also works on the Message Batches API with Claude Opus 5, Claude Sonnet 5.5, Claude Sonnet 5, Claude Haiku 5.5, Claude Opus 4.8, Claude Opus 4.7, Claude Opus 4.6, and Claude Sonnet 4.6.